`data` is the array of time buckets returned by the Claude API's legacy Messages usage report, `GET /v1/organizations/usage_report/messages`. Buckets are listed oldest first, one for each `bucket_width` interval (the requested time granularity), and a page holds at most `limit` of them. Intervals with no usage are included with an empty `results` list. Every bucket has an inclusive `starting_at` and an exclusive `ending_at`, both in RFC 3339 format.

```json
{
  "ending_at": "2025-08-02T00:00:00Z",
  "results": [],
  "starting_at": "2025-08-01T00:00:00Z"
}
```